A technical writer, Ben, packed an enormous reference document into a skill. The skill does nothing but explain things, yet the plugin isn't rated `contained`, and his reviewer asks what happened.

The Plugins API's `reach` field, for Claude Enterprise organizations only, classifies a served version as `remote`, `privileged` or `contained`, or leaves it `null`. It withholds `contained` when it couldn't examine something relevant. If the frontmatter or text of a skill, command or other Markdown file that could change the value could not be read, or was past a size limit, the version is `null` or `privileged`. It is `remote` if something else it declares, such as an MCP server or a CLI, makes it so.

For Ben, an oversized or unreadable Markdown file is therefore one possible explanation, separate from hooks, pre-approved tools or shell commands.